A run, the term in Anthropic's guide "Building always-on agents" for one period of an always-on agent's work, can end in three ways. The agent sends a message to the outbox (the table of outgoing messages), decides that nothing needs to be sent, or uses a deferred tool call to request permission or additional input. The guide says most always-on agents can get by with a "send" tool that delivers the message directly to the user. A formal outbox is needed only to pace the agent's messages or allow it to recover from errors.